**What does `args` change on a command hook?**

*New to Claude Code hooks. Some examples have only `command`, while others add an `args` list. Is that a style thing?*

It changes how the hook launches. Every command hook needs `command`; adding the optional `args` list switches it to exec form. Claude Code then resolves `command` as an executable on `PATH` and spawns it directly, with no shell. Each `args` element arrives as one argument exactly as written, and path placeholders such as `${CLAUDE_PLUGIN_ROOT}` are substituted into `command` and each element as plain strings.

```json
{
  "type": "command",
  "command": "node",
  "args": ["${CLAUDE_PLUGIN_ROOT}/scripts/format.js", "--fix"]
}
```

Set `args` whenever the hook references a path placeholder, because no quoting is needed. On Windows, `command` must resolve to a real executable such as a `.exe`.